# How to sort the error responses of a Linked billing token refresh

A refresh request for a customer's OAuth tokens in Linked billing (Claude Platform OAuth, currently a Beta Service) can fail with responses that need different handling. This Python function sorts an error response from `auth.claude.com` into four actions. The caller passes in values that it has already parsed, with `error` as the OAuth error name.

```python
def next_action(status, has_retry_after, top_level_type, error):
    if error == "invalid_grant":
        return "stop"
    if status == 429:
        return "wait"
    if status == 503 and has_retry_after and top_level_type == "error":
        return "wait"
    if 400 <= status < 500:
        return "fix"
    return "resend_once"
```

**wait:** Nothing was revoked. Pause for at least the `retry-after` time and send the refresh again. A `429` may lack the header, and then you back off first. A `503` qualifies only with both marks; with one or none, it is an ordinary `5xx`.

**fix:** Nothing was revoked here either, but the cause needs correcting before you resend.

- `unauthorized_client`: read `error_description`, which usually names the cause, such as a missing default workspace or `offline_access` removed from the app. If the operator service account was changed or archived, resending can't help.
- `invalid_client`: the client assertion, the JWT that authenticates your app, failed.
- `invalid_scope`: the request carried a `scope` parameter, or the app no longer has `billing:attribution`.
- Anything else, such as `invalid_request`: correct the request.

**resend_once:** The refresh might have succeeded. Send it once more immediately, as you would after a network drop that followed the send, so that it arrives within 30 seconds of the token's replacement. Count from your first send. Store and use only the tokens that this second request returns. If it fails, goes unanswered or would be late, never send that token again, and link the customer again.

**stop:** Stop refreshing that customer.